A freelance developer named Tomás has to add a login feature and repair a rate limiter for the same client. He would like two copies of Claude Code running side by side without one overwriting the files that the other is editing.

The answer in Anthropic's AI-native SDLC playbook (August 21, 2026) is to give each parallel task its own git worktree. A worktree is a separate checkout on its own branch, and that separation is what stops sessions from colliding on files. Tomás opens one terminal and runs:

```
claude --worktree feature-auth
```

In a second terminal he runs:

```
claude --worktree fix-rate-limit
```

The setup needs a git repository, since the isolation comes from worktrees. The playbook also lists permission settings tuned so that sessions are not left waiting on approval prompts for commands the organization considers safe.